The release plan at a wedding-planning software company has two tickets: "switch on upload checking for Claude" for the admin, and "write the upload rules" for the backend developer. They are scheduled in that order, which is backwards.

The company uses Inference hooks, available only to Claude Enterprise organizations. Its AI security server, the HTTPS service that returns allow or deny verdicts to Anthropic, correctly answers allow whenever a frame's top-level `type` is unfamiliar. To a server written only for prompts, the file frame is unfamiliar. If an Owner turns on **Check files** first, each upload reaches that fallback and is allowed, so every file gets through until rules exist.

The developer should deploy the file frame rules first and tell the Owner afterward that **Check files** can be turned on.